**Q: How do I change the signing secret on a live MCP webhook subscription without breaking deliveries already in flight? Is there a rotate call, or does the server do it on a schedule?**

You rotate through a refresh. Under the MCP Events extension (SEP-3415, created 2026-10-05, Final), the client supplies a new `delivery.secret` when it refreshes the subscription with `events/subscribe`, and the idempotent upsert replaces the old one. There is no server-initiated rotation.

For a short grace window the server SHOULD dual-sign with both the old and new secrets, so that in-flight deliveries verify under either. The `webhook-signature` header may then hold several space-delimited signatures:

```
v1,<sigA> v1,<sigB>
```

Your receiver accepts the delivery if any of them verifies, so make sure it handles more than one value.